**Q: My rollup proposal report from the TRES Finance plugin marks a rule HIGH impact, in green. Shouldn't something that big be flagged red?**

Green is intended. The `tres-rollup-rules` skill in the TRES Finance plugin for Claude Code states that "high volume is a GOOD result, never an alarm". Impact badges in its HTML proposal report are green for HIGH, indigo for MEDIUM and grey for LOW. Red is reserved for actual problems in the validation status and is never used for impact.

The report also has a skipped table, which includes the candidate rules that the review gate dropped, with a note such as "0 matching sub-txs".